**Q: How much does prompt caching really save on a Claude agent? And do the answers get worse?**

Quality is unaffected and responses come back faster, so it is the first cost lever to try on Claude Platform. Prompt caching bills repeated context at the cache-read price instead of the full input price. In Anthropic's tests it cut a research agent's cost by a factor of 4.8 to 7.2 and a small triage agent's cost by 83% to 86%.

In an agent loop, most input tokens should be cache reads. This Python snippet checks a Claude API `response`:

```python
usage = response.usage
print(usage.cache_read_input_tokens, usage.input_tokens, usage.cache_creation_input_tokens)
```

If the first number is small next to the other two combined, confirm that caching is engaged and that the prefix stays the same between requests.